# Reading Versus Writing Salesforce Opportunities in crm-autopilot

The `crm-autopilot` skill in Anthropic's small-business plugin reads many fields on a Salesforce Opportunity, the record for a deal, but writes only two. Those writes happen only in the skill's cleanup path and only on the owner's approval.

| Field | How it is read | Whether it is written |
|---|---|---|
| `Name` | Shown to the owner; fuzzy-matched against the email subject or meeting title | No |
| `StageName` | Discrepancies are flagged | Never |
| `Amount` | Flagged if a recent email or meeting implies a change | Never |
| `CloseDate` | Flagged if in the past on an open opportunity | Proposed when the evidence names a date |
| `NextStep` | Read | Proposed from the extracted next step |
| `OwnerId` / `Owner.Name` | Shown to the owner | Never changed |
| `IsClosed` | Filter for the open pipeline | No |
| `LastActivityDate` | Stale-deal detection | No |

For `StageName` and `Amount` the rule is to flag and defer, and the skill notes that stage drives the forecast the owner reports to other people. It never creates an Opportunity unprompted and never closes one.

Two reads need care. `LastActivityDate` is set by completed Tasks and Events, and it is null on a record that has never had an activity logged. The skill counts such a record as the quietest deal, not as "no data".

`OpportunityContactRoles`, which shows whether the participants in an email or meeting are on the opportunity, is a child object and not a column. It takes a subquery:

```sql
SELECT Id, (SELECT ContactId, Role FROM OpportunityContactRoles) FROM Opportunity WHERE Id = ...
```